Daniel, a cloud architect, runs an organization managed in Anthropic's Enterprise Admin Console. His teams reach Claude models through several cloud providers, and he wants those connections to use an address he chooses. One team also works in AWS GovCloud, and he wonders which endpoints it will use if he sets no address at all.

Claude Code 2.1.336 covers both questions. For organizations managed in the Enterprise Admin Console, it added support for a base URL, the address a connection uses, on Amazon Bedrock, Mantle, Google Cloud's Agent Platform and Microsoft Foundry connections. In those same organizations, the release also changed Amazon Bedrock connections in AWS GovCloud that have no base URL to use the FIPS endpoints. Daniel can therefore set a base URL on each of the four connection types, and his GovCloud Bedrock connection uses FIPS endpoints if he leaves it unset.